`BetaManagedAgentsAgentToolset20260401Params` is the beta Java SDK class for the built-in toolset of Claude Managed Agents. An agent can carry it together with an MCP toolset, each added by its own `.addTool(...)` call. The built-in toolset's default permission policy is set through `.defaultConfig(...)`, here to `BetaManagedAgentsAutoPolicy`, with both web tools disabled.

```java
var builder = AgentCreateParams.builder()
    .addMcpServer(BetaManagedAgentsUrlMcpServerParams.builder()
        .name("github").url("https://api.githubcopilot.com/mcp/").build())
    .addTool(BetaManagedAgentsAgentToolset20260401Params.builder()
        .defaultConfig(BetaManagedAgentsAgentToolsetDefaultConfigParams.builder()
            .permissionPolicy(BetaManagedAgentsAutoPolicy.builder().build())
            .build())
        .addConfig(BetaManagedAgentsWebFetchToolConfigParams.builder().enabled(false).build())
        .addConfig(BetaManagedAgentsWebSearchToolConfigParams.builder().enabled(false).build())
        .build())
    .addTool(BetaManagedAgentsMcpToolsetParams.builder().mcpServerName("github").build());
```